The engineering plugin in Anthropic's `anthropics/knowledge-work-plugins` GitHub repository is a software engineering plugin. It was designed primarily for Cowork, Anthropic's agentic desktop application, and it also works in Claude Code. Its areas of help are standups, code review, architecture decisions, incident response, debugging and technical documentation. Anthropic describes it as suitable for any engineering team, usable with only the user's own input or with source control, project tracker and monitoring tools connected.